A grocery-delivery company pays for everything through one Google Cloud project. The developer who runs its substitution-suggesting agents on a self-hosted Claude Managed Agents server wants the model calls to appear on that project's bill.

The provider to choose is Claude Models on Google Cloud (Google managed), whose `inference.provider` value is `vertex`. In the server's settings file:

```yaml
inference:
  provider: vertex
  region: us-east5
  project_id: my-project
  #model_id_overrides:
  #  claude-haiku-4-5: claude-haiku-4-5@20251001
```

`project_id` is what meets the billing goal: calls are made in that project and billed to it. `region` can't be omitted. Its value is either a location of Google Cloud's Agent Platform that offers the models you use, such as `us-east5`, or `global`.

The commented `model_id_overrides` lines are optional. Uncomment them when the account has a model under a different ID from the one the server sends, as with `claude-haiku-4-5` mapped to `claude-haiku-4-5@20251001`.